Fatima's travel-booking server sometimes needs two things from the client before it can go on, and she planned to send them as a numbered array, hoping the answers would come back in the same order.

The Model Context Protocol (MCP) 2026-07-28 schema uses names instead of positions. `InputRequests` is a map of server-initiated requests that the client must fulfill. Each key is an identifier that the server assigns, such as `github_login` or `capital_of_france` in the schema's example. Each value is a request object, which in that example has a `method` and `params`.

Fatima picks her own descriptive keys, places a request object under each one, and returns the map in the `inputRequests` field of an `InputRequiredResult`, the result that signals more input is needed. The client's `InputResponses` map uses matching keys, so she can pair each answer with its question.